An animation studio plans to hand its release chores to an agent. The checklist says to clone over SSH, pull the large texture files stored with Git LFS, push a version tag, and remove the finished feature branch.

On self-hosted Claude Managed Agents, those four steps aren't available. Agents can't use SSH or Git LFS, can't push tags, and can't delete branches.

What the agent can do is read the cloned code and push changes to branches allowed in `git.allowed_push_refs`. The studio attaches the repository with its HTTPS URL and an access token through a `github_repository` resource, and leaves tagging, branch cleanup and LFS work to people or other tooling. The team also checks its repositories against the platform's Git settings and limits.